**Who decides when a Claude model gets retired on Bedrock, Anthropic or AWS? I'm scheduling our move off Claude Opus 4.5.**

AWS does. Amazon Bedrock is a partner-operated platform, and on those platforms the partner sets the lifecycle dates. They can differ from the schedule that applies to the Claude API, so a Claude API retirement date isn't a safe basis for a Bedrock migration plan.

Use each reference for its own job. Anthropic's Model deprecations page defines the lifecycle terms, Deprecated and Retired. Amazon Bedrock's model lifecycle page gives the current retirement date of any model on Bedrock. Claude Opus 4.5 (`anthropic.claude-opus-4-5-20251101-v1:0`) is marked deprecated, so look it up on the Bedrock lifecycle page and plan from that date.